Backend access and capacity is one of the week-one requests in Anthropic's article "Don't let infrastructure slow down your agent build." It asks for three things: API access to each live system the agent will call, that system's connection and rate limits, and a replica to load test with bursts and retries before the first production run. System owners are the usual owners. Exposing an API and provisioning the replica are the steps that can cause delay.